# Troubleshooting: a value in Claude Code's `settings.json` is ignored

**Symptom.** You changed permissions, hooks, environment variables or a model default in `settings.json`, and Claude Code behaves as if you had not.

**Confirm the key.** Allowing or blocking particular tool calls is done with `permissions` or `hooks`. Scripts that run before or after tool calls go under `hooks`. Session environment variables go under `env`.

**Confirm which copy you edited.** `settings.json` exists at project scope (`.claude/settings.json`) and at global scope (`~/.claude/settings.json`), and the project copy ranks higher. For most single-value keys, such as `model`, the highest-ranked value is used. Most lists, such as `permissions.allow`, merge across files.

**Look for a local override.** `.claude/settings.local.json` ranks above the project's `settings.json`. It is a project-only file for personal overrides that stay out of git, and Claude Code gitignores it upon saving a setting there. Because it is not meant to be committed, it can explain why your result differs from a teammate's.

**Check how the session was launched.** Command-line flags such as `--permission-mode` or `--settings` override `settings.json` for that session.

**Check the environment.** Certain environment variables win over the setting they correspond to. This is not a uniform rule, so check the behavior of each variable individually.

**Ask about managed settings.** An organization can deploy managed settings, and these take precedence over every settings file and over values passed with `--settings`, apart from some exceptions. Outside those exceptions, editing your own files or passing `--settings` will not change a managed value.